A contracts attorney has an hour to check a review grid and wants to go straight to the shaky answers, then mark what she has confirmed.

The tabular-review skill in the corporate-legal plugin of Anthropic's claude-for-legal repository colors each Google Sheets cell by its state. Cells marked `answered` keep the default fill, `unclear` or `needs_review` cells are light yellow, and `not_present` cells are light gray. The spec has Claude apply these fills through the Sheets API, using `repeatCell` with `userEnteredFormat.backgroundColor` inside `batchUpdate`.

After each group of columns comes a `Verified` column. It is blank by default and carries a dropdown offering `✓ | ✗ | ?`, set up with `setDataValidation`. She can start with the yellow cells and record her result for each group in the dropdown beside it.